Jus AI by Jus Mundi (Light Mode) is a listing in the Claude marketplace on claude.com, where it carries the tagline "AI-powered global arbitration intelligence". Users can add it to Claude from the listing page. Once added, it gives access to Jus Mundi's Light AI mode, a mode that Jus Mundi describes as built for speed.